# Glossary for developers arriving at Claude Haiku 5.5

These terms come up when Messages API code moves from Claude Haiku 4.5 to Claude Haiku 5.5.

**Adaptive thinking.** The thinking mode of Claude Haiku 5.5. A request gets it by omitting `thinking` or by sending `{"type": "adaptive"}`, and `output_config.effort` controls how much the model thinks, as in `"output_config": {"effort": "medium"}`. It takes the place of the manual budget, `thinking: {"type": "enabled", "budget_tokens": N}`, which Claude Haiku 5.5 answers with a 400 error.

**Browser use tool.** The tool `browser_toolset_20260801`, meant for tasks inside webpages. Claude Haiku 5.5 supports it. Claude Haiku 4.5 does not.

**Image tier.** The limits above which an image is downscaled. Claude Haiku 5.5 is on the high-resolution tier, with limits of 2,576 pixels on the long edge or 4,784 visual tokens. Claude Haiku 4.5 and older Haiku models are on the standard tier, with limits of 1,568 pixels or 1,568 visual tokens. A 2,000 by 1,500 pixel image therefore costs about 2.5 times as many visual tokens on Claude Haiku 5.5 as on Claude Haiku 4.5.

**Prefill.** A final assistant turn in `messages` that the model continues. Claude Haiku 4.5 accepts one if thinking is off, while Claude Haiku 5.5 returns a 400 error with thinking on or off. A prefill that forced an output format gives way to structured outputs or, for classification, to tools with enum fields.

**Thinking block clearing.** The feature that removes older thinking blocks from a conversation. It matters on Claude Haiku 5.5, which keeps the thinking blocks of earlier turns in context, where they add input tokens. Claude Haiku 4.5 keeps only the latest turn's blocks.